Multi-line instructions for Claude's system prompt keep their line breaks in Claude Desktop on third-party (3P) deployments when they arrive in a JSON, `.mobileconfig` or `.reg` file. The text box in Group Policy (ADMX) and Intune accepts only one line. Length matters as well: text beyond 3,000 characters causes a configuration error, and the whole value is ignored instead of being cut down. Both rules belong to the `organizationInstructions` key.